**Matching on the SSO subject**

The subject value that a product receives when someone signs in through single sign-on is also the key for locating that person when Claude presents an assertion signed by the customer's identity provider. ID-JAG, the Identity Assertion JWT Authorization Grant format, obliges the `sub` claim to match that SSO subject. A connector's authorization server pairs `sub` with the issuer claim `iss` and looks up the workspace member using both values. This is the lookup for identity provider-issued assertions in Enterprise Managed Auth, a connector feature for Claude's Team and Enterprise plans.